**An HTTP 400 from a mismatched spend limit scope**

If a Claude Enterprise organization asks for a `workspace` or `organization` spend limit, or a Claude Console organization asks for a `user` one, the Claude API answers with status 400. The valid pairings are narrow: `user` scope belongs to Claude Enterprise, while `organization` and `workspace` scopes belong to Claude Console, where setting them by API is an early access preview. This check applies to the `scope` parameter of Set Spend Limit, the beta method at `POST /v1/organizations/spend_limits`.